**Practice incident review: a retyped compose file for an MCP tunnel**

*Scenario.* An engineer doing the manual Docker Compose install of MCP tunnels on Claude Platform (research preview) retyped the compose file from memory and generated certificates as the host user. The retyped `cloudflared` service looked like this:

```yaml
cloudflared:
  command: tunnel --no-autoupdate run
  environment:
    - TUNNEL_TOKEN
```

*Finding 1: every request got a 503.* The manual flow pushes no ingress rules to cloudflared, so its forwarding target has to come from a flag. The complete command is `tunnel --no-autoupdate run --url http://localhost:8080`.

*Finding 2: the network setting was missing.* The URL says `localhost`, yet the proxy is a separate container. The line `network_mode: "service:mcp-proxy"` puts cloudflared in the proxy's network namespace, and that is how `localhost:8080` reaches the proxy.

*Finding 3: the proxy could not open its key.* The file `data/tls.key` belonged to the host user, while `mcp-proxy` runs as the non-root UID 65532. Without the world-read bit, the container cannot open a host-owned file in the bind mount. The reference remedy is `chmod 644 data/tls.key`.

*Finding 4: the hardening lines were dropped.* The reference file pins `cloudflare/cloudflared` and `us-docker.pkg.dev/anthropic-public-registry/images/mcp-proxy` by SHA-256 digest. Both services carry these settings:

```yaml
user: "65532:65532"
read_only: true
security_opt:
  - no-new-privileges:true
cap_drop:
  - ALL
```

*What was already correct.* The token reached cloudflared through the `TUNNEL_TOKEN` environment variable. The proxy had its two read-only mounts, `./config/mcp-proxy.yaml:/etc/mcp-gateway/config.yaml:ro` and `./data:/data:ro`.